While reviewing Terraform state for a university's Slack setup, an IT administrator sees the same field name in two places and wonders whether the two values describe the same channel. The state comes from the `anthropic_beta_claude_tag_slack_workspace` resource of the Anthropic Terraform provider (public beta), which stands for a Slack workspace the organization has connected.

The repeated field is `slack_channel_id`, and its meaning depends on the block that contains it. In `sources.reply_mode.slack_channel`, it is the channel's identifier. In `sources.reply_mode.slack_parent_channel`, it is the parent channel's identifier. Both are Strings, both are read-only, and both values start with `slch_`, so the prefix alone cannot tell him which is which. He has to look at the path: `slack_channel` for the channel, `slack_parent_channel` for its parent. Neither value is something he writes into his configuration.